A connector declared in `.mcp.json` is not necessarily working, and showing it as connected would mislead users into believing something is wired up when it is not. For that reason, the ✓ mark is reserved for connectors where an MCP tool call really succeeded, while configured-but-untested ones get ⚪ plus a single line explaining how to confirm them. This instruction to Claude appears in the `cold-start-interview` skill of the `ai-governance-legal` plugin in Anthropic's `claude-for-legal` repository.